**Enforcing rules on a Claude Code agent team's work**

You can stop a teammate from going idle, refuse a new task, or refuse to let a task be marked done by having a hook exit with code 2, which also sends feedback in each case. The hook to use depends on the moment you want to intercept. To keep a teammate working when it is about to idle, use `TeammateIdle`. To block a task during creation, use `TaskCreated`. To block a task from being marked complete, use `TaskCompleted`. These quality gates belong to agent teams, which are experimental in Claude Code and need `CLAUDE_CODE_EXPERIMENTAL_AGENT_TEAMS=1`.